A staged change is the form taken by every write that the merchant agent in the open-source Claude for commerce blueprint proposes: a listing update, price change, inventory action, promotion, or campaign. Each one carries a server-generated ID and appears to the operator as a preview card. Guardrails such as maximum price move, promotion depth, restock size, campaign budget, and protected fields are checked at staging and again at application.